**What `versions.list` yields for an agent**

`client.beta.agents.versions.list(agent.id)` fetches every version that a Claude Managed Agents agent has had. Managed Agents is in beta, and an agent gains a version whenever an update changes its configuration. Each entry exposes `version` and an `updated_at` timestamp. The results are paginated, and the Python SDK can fetch every page, so an ordinary `for` loop covers the complete history.

```python
for version in client.beta.agents.versions.list(agent.id):
    print(f"Version {version.version}: {version.updated_at.isoformat()}")
```